**Should my client run every custom tool call that a Managed Agents session emits?**

*I assumed an `agent.custom_tool_use` event simply means "run this now", so my TypeScript handler executes the tool as soon as one shows up. A colleague says that's wrong.*

Your colleague is right. In Claude Managed Agents (the `client.beta.sessions` API), the `agent.custom_tool_use` event carries the tool's `name` and `input`, plus an `evaluated_permission` field whose value is `allow`, `ask` or `deny`. Your event loop has to branch on that field:

- `allow`: run the tool and send a `user.custom_tool_result`.
- `ask`: get a decision, send a `user.tool_confirmation`, and run the tool only if it was approved.
- `deny`: do nothing, since the server answers the call.

A handler that ignores `evaluated_permission` would run calls that were denied or still awaiting approval.